Why would the `upstream` readiness check keep failing after a valid Claude API key has been written to `.env`? On self-hosted Claude Managed Agents running the development-only Docker Compose stack, that failed check means the Claude API turned the key down, and the key in use may not be the one in the file. When the shell defines the same variable, Compose takes the shell's value. Clear it in the terminal used for Compose before running `docker compose up -d` again:

```bash
unset ANTHROPIC_API_KEY
```